**Five idle minutes do not destroy a container**

After about 5 minutes without activity, a code execution container used for programmatic tool calling on the Claude API is checkpointed. Sending a request with the container's ID brings it back, provided the request falls inside the 30-day window that begins at creation. Once those 30 days pass, the container expires. A user who pauses an analysis for an hour can therefore continue in the restored container. The timestamp returned next to the container ID is a shorter rolling value that doesn't indicate the 30-day limit; its field name is `expires_at`.